When Anthropic should stop trusting a particular certificate for a tunnel, the action to take is archiving. Archiving drops the certificate from the tunnel's trusted set, and the certificate record is kept afterwards. In the Claude API this is done with the Archive Tunnel Certificate endpoint of the Tunnels API, a research preview that needs the `anthropic-beta: mcp-tunnels-2026-06-22` header. Be careful with a tunnel's final non-archived certificate: once it is archived, the tunnel refuses MCP traffic until another is added.